**`web_search` and `web_fetch` in the Daily brief quickstart**

`web_search` and `web_fetch` are disabled in the Daily brief quickstart's `agent.md`, and the project's CLAUDE.md says to keep them that way. The reason is where they execute: both run outside the sandbox of the Claude Managed Agents session. As a result, the allowlist defined in `environment.yaml` does not apply to them.